**Q: `ComplianceSettingsStateParam` in the Claude API: what shapes can it take?**

It takes one of two shapes. In the Claude API's Compliance Settings, `ComplianceSettingsStateParam` is a union whose members are `ComplianceSettingsStateEnabledParam` and `ComplianceSettingsStateDisabledParam`. Both members are objects with a `type` field.

`ComplianceSettingsStateEnabledParam` carries `type: "enabled"`:

```json
{"type": "enabled"}
```

`ComplianceSettingsStateDisabledParam` carries `type: "disabled"`:

```json
{"type": "disabled"}
```

The union is a separate type from `ComplianceSettingsState`, whose members are `ComplianceSettingsStateEnabled` and `ComplianceSettingsStateDisabled`. The two unions use the same `type` values, `"enabled"` and `"disabled"`, and the `Param` suffix marks the names belonging to `ComplianceSettingsStateParam`.